**An ID string in one file, a dictionary in another**

During code review at a podcast-hosting company, a new hire notices that two Python scripts start the show-notes assistant differently and asks which one is wrong. Neither is. In Claude Managed Agents, the `agent` argument of `client.beta.sessions.create` takes two shapes.

```python
# Bare ID string
session = client.beta.sessions.create(
    agent=agent.id,
    environment_id=environment.id,
)

# Reference object that also names the version
session = client.beta.sessions.create(
    agent={"type": "agent", "id": agent.id, "version": agent.version},
    environment_id=environment.id,
)
```

The first passes only the identifier. The second adds the version, which exists because agents are versioned objects. Both refer to an agent that `client.beta.agents.create` produced earlier, and neither one creates an agent. If the show-notes agent has not been made yet, `agents.create()` has to run before either script can start a session.